**Q: Cost and Usage API: what product value gets me spend for the new unified Claude experience, and are `chat` and `cowork` dead now?**

Use `chat_cowork_unified`. The Cost and Usage API reports tokens and spend for the new unified Claude experience (Chat and Cowork unified, on Enterprise plans) under that product value, and you can filter to it with `products[]`. The `chat` and `cowork` values still work. They cover usage from members who didn't have the new unified Claude experience at the time the usage happened. If you want a complete total of chat and Cowork tokens or spend while members are moving over, add up all three values: `chat`, `cowork`, and `chat_cowork_unified`.